A comic book price guide has a blocklist of 75 auction scraper sites, gathered from reader complaints. The developer is configuring a Managed Agents agent and plans to paste all 75 in so that its searches avoid them.

The right field is `blocked_domains` on the agent toolset's `web_search` entry, but the list is too long. In Managed Agents, where web domain restrictions are in Beta behind the `managed-agents-2026-04-01` header, an `allowed_domains` or `blocked_domains` list holds at most 64 domains. The cap is counted per list, so `web_search` and `web_fetch` each have their own room for 64. It is one of the ways Managed Agents differs from the Messages API.

The developer can trim the blocklist to the 64 worst sites. Another route is to switch the entry to `allowed_domains`, naming up to 64 trusted price sources as the only reachable hosts.